An organization that wants to decide whether its people can turn to Claude during their lessons in Claude Academy does so with a single setting, named Claude in Academy. The organization must be on a Team or Enterprise plan to have it. Running Claude through the organization's own cloud provider rules the setting out, and so does having a HIPAA-ready configuration.